**I mostly abstract leases and loan agreements. I believe CREparser Deal Review has dedicated tools for both, with a template tool on the lease side only. Have I got that right?**

Yes. The tool list in the Claude marketplace listing for CREparser Deal Review shows three lease tools and two loan tools. The lease tools are lease_save_template, lease_show_abstract and lease_validate_abstract. The loan tools are loan_show_abstract and loan_validate_abstract. Both document types have a show and a validate tool for the abstract, while the template-saving tool, lease_save_template, appears only with the lease prefix. The listing describes a loan abstract as covering the loan's terms, reserves and deadlines.